**Q: My impression is that companies are moving past using AI agents for one-off chores and toward bigger workflows. Does Anthropic's survey back that up?**

Yes. In its December 9, 2025 article on the 2026 State of AI Agents Report, Anthropic described exactly that pattern. The survey of over 500 technical leaders, run with the research firm Material, showed organizations shifting away from simple task automation and toward complex, multi-step workflows. Those workflows span teams and business functions. Anthropic called this a "clear pattern" in the findings, and the same article said that agents had gone from experimental to an essential part of an organization's tech stack.